A platform engineer is moving a booking application to a newer version of the same technology. The check comes back with two complaints: the "before" figures were typed in by someone rather than measured, and one quiet change in behavior is not named by any test.

In the Code Modernization plugin for Claude Code, this kind of move is a same-stack uplift, and the `modernize-verify` command sends both complaints to the same place:

```
/code-modernization:modernize-uplift $system
```

A baseline that was typed by hand is measured again in Step 4 of the uplift command. A silent delta that no test names gets a characterization test there. The engineer replaces `$system` with the application's system name. This is also the command that `modernize-verify` names for an uplift's other failing tests or differences, so both special cases follow the route of an ordinary uplift failure.